**Q: When the differentiation skill builds easier and harder versions of a math lesson, what are those tiers anchored to?**

Each is anchored to a neighboring standard from the Learning Commons Knowledge Graph. Anthropic's `k12-lesson-differentiation` skill produces below, at and above proficiency-level versions, and in math it calls the progression tool in both directions using the resolved standard's identifier:

```
find_standards_progression_from_standard(caseIdentifierUUID, direction="backward")
find_standards_progression_from_standard(caseIdentifierUUID, direction="forward")
```

The backward call supplies the single primary prerequisite standard, which grounds the Below tier. The forward call supplies the single primary forward standard, which grounds the Above tier. Both are extracted verbatim, and the skill calls omitting either one a critical failure. This sequence applies when the Knowledge Graph connector is available.